**I heard automatic plugin sync from GitLab to claude.ai is impossible unless the token has Maintainer rights. Our token only reads. Are we stuck?**

You aren't. Maintainer matters only if you want Claude to create the GitLab webhook for you. For that, a legacy token needs the `api` scope, or a fine-grained token needs **Webhook: Create and Delete** added to its read permissions, and either one needs the Maintainer role.

A token that can't create webhooks still supports **Sync automatically** for your organization's plugin marketplace. The difference is timing and effort: someone adds the marketplace's webhook in GitLab, and automatic sync begins after that. The token itself lives in your GitLab configuration on claude.ai, which is in public beta.